**Repeating a request to disable a federation rule**

Suppose a cleanup script tries to disable a workload identity federation rule for a workspace where the enablement is already gone. The Claude API treats that DELETE as a success, so the script does not have to check first whether the removal has happened. This property is called idempotency, and it applies to the Remove Federation Rule Workspace endpoint, `DELETE /v1/organizations/federation_rules/{federation_rule_id}/workspaces/{workspace_id}`, which is called with an OAuth access token scoped to `org:admin`.